The Claude Code extension can be found from inside your editor by name. Open the editor's Extensions view, search for "Claude Code", and install the extension from there. This is an alternative to the direct install links for VS Code and Cursor. Extension marketplaces are third-party software, which Anthropic doesn't endorse, maintain, or audit.